**Default OAuth scopes for Google sign-in**

*Claude Desktop on 3P, Google Cloud, in-app sign-in. Which scopes does it ask for out of the box?*

Four of them. When Claude Desktop on 3P uses in-app Google sign-in with Google Cloud's Agent Platform (formerly Vertex AI), its default request in the Google consent flow covers these OAuth scopes:

```
openid
email
profile
https://www.googleapis.com/auth/cloud-platform
```

A scope names a kind of access that the app asks the user to grant. In-app Google sign-in is the approach in which users sign in with their own Google account from the app, and it requires both `inferenceVertexOAuthClientId` and `inferenceVertexOAuthClientSecret` to be set. The last scope is written as the full URL shown above, while the first three are short names.